A licensed professional with a matter before a state board may need to work out which deadlines apply, find a way through the situation, and write a structured response letter that fits the jurisdiction. Among the public service MCP connectors that Anthropic announced in "Claude for the legal industry," which connect Claude to outside legal tools, the one that helps with those three tasks is BoardWise.